If a computer's managed settings name one cloud provider and region, yet Claude Code uses another after the developer signs in to an organization managed in the Enterprise Admin Console, the console's connection is the reason. It supplies the provider, region, project, resource, provider base URL, and custom request headers in place of the computer's `env` values. A similar swap happens for models: `availableModels` on the computer gives way whenever the console has a **Model list**.